**Q: I'm new to this plugin. If I ask something like "Is Stripe a good fit?", what is Claude actually supposed to weigh?**

The Common Room plugin's account-research skill treats that as a combined-reasoning question: Claude fetches the data first and then reasons over it. It compares the account's size, industry, tech stack and hiring to your ICP, meaning who your company sells to. The ICP comes from the company context, which covers what your company sells and to whom.

Claude is also told to note timing signals such as funding, trial status or an activity spike. For every conclusion, it must say which returned values the conclusion rests on, so you can trace a fit judgment back to the data.